A confirmed rate needs no label when a Claude for Manufacturing skill prices a job on it, but it does get a citation in the form "plant profile, confirmed by <name> on <date>". Older profiles keep such rates in their own `### Commercial rates` section. Otherwise the skill reads the `## Plant rates` block, and it locates that block at the `rates_path` returned by `plant_setup.py find`.